A quiz generator built on the Claude API is told to write "at least three questions" per lesson. In the eval, outputs containing exactly three questions are all marked as failures. A look at the scoring code shows that it passes only counts greater than three.

The fault lies in the grader, the function that turns an output into a score. A grader may be an exact match, a unit test, an end-state check or an LLM judge (a model that does the scoring), and in every form it has to reward what the prompt asks for. When prompt and grader drift apart, models that follow instructions get penalised.

Here the fix is to accept three or more. Another common drift is a prompt that asks for an explanation while the grader checks only the number. Reading the prompt and the grader side by side exposes both.